A revenue operations manager keeps her company's customer records and process rules in Salesforce, while her colleagues increasingly start their work in an AI assistant. She wonders whether the two vendors have done anything to bring those records and rules to the assistant.

They have, under the name Claudeforce. In August 2026, Salesforce and Anthropic deepened their partnership with Claudeforce, which brings Salesforce's data, workflows, business logic, and governance directly into Claude, according to Anthropic's Salesforce case study.

The list has four items, so it covers more than records: workflows, business logic, and governance come into Claude along with the data. Claudeforce launched with Salesforce in Claude, a plugin with 37 prebuilt sales skills. It followed an earlier step in October 2025, when Salesforce named Claude a preferred model for Agentforce 360.